**Inventory: what lives on the host and what lives in the sandbox**

In the spawn-script setup for self-hosted Claude Managed Agents (beta), a host-side poller claims work and your script starts one sandbox per session. This reference shows where each piece belongs.

| Item | Location | Reason |
| --- | --- | --- |
| Poller, `ant beta:worker poll --on-work ./spawn.sh` | Host | It claims work and calls the script once for each work item. |
| `jq` | Poller host | The work item arrives as JSON on standard input, and the script extracts its secret with `jq -r '.secret // empty'`. |
| Environment key | Host only | The worker authenticates with the work item's secret instead. |
| `ANTHROPIC_WORK_SECRET` | Exported by the script, passed to the sandbox | It holds that secret. |
| `ant` CLI, entrypoint `ant beta:worker run` | Sandbox image | The sandbox reads session details from environment variables, handles the session and exits. |
| `/bin/bash` | Base image | It is required. |
| `curl` | Image build | It only downloads `ant`. |
| Output directory | Host, mounted at `/workspace` | Deliverables remain retrievable after the sandbox exits. |

Two things cross the boundary, five variables and one mount:

```bash
exec docker run --rm \
  -e ANTHROPIC_SESSION_ID -e ANTHROPIC_WORK_ID \
  -e ANTHROPIC_ENVIRONMENT_ID -e ANTHROPIC_BASE_URL \
  -e ANTHROPIC_WORK_SECRET \
  -v "/host/outputs/$ANTHROPIC_SESSION_ID":/workspace \
  your-image
```

A launcher other than Docker must pass those same five variables, never the script's entire environment. The script creates the mounted directory beforehand with `mkdir -p "/host/outputs/$ANTHROPIC_SESSION_ID"`, and the parent path is your choice. Besides deliverables, that directory ends up with intermediate files and the downloaded `skills/` tree.